Human Review, in full Anthropic Human Review, is the arrangement in which a small, specialized Anthropic team may examine findings from automated safety monitoring, the systems that look for misuse patterns across many requests. It can be on for workspaces that use Anthropic-managed storage, which is storage that Anthropic runs. Enterprise Frontier Safeguards (EFS), currently in beta, never has it on: for an EFS workspace it is always off, and people at your organization review the findings.